**Contacting Support while reading help articles**

Suppose someone who uses the Claude API is browsing Anthropic's help articles and decides to ask the Support team a question. There is no need to go elsewhere to make contact. The user looks to the bottom right of the page and clicks the icon shown there, which is the message icon of the Claude Help Center.